"Nothing else changes for you," reads the draft announcement from a slide-deck generator that is about to stop using customer-supplied Claude API keys. The developer reviewing it strikes the sentence out.

Under Linked billing, the customer still pays, but the requests run in your organization, with your rate limits and your data terms. Four things that a customer may have on their side don't apply to those requests:

- zero data retention
- a business associate agreement (BAA)
- customer-managed encryption keys (CMEK)
- an IP allowlist

Weigh this before moving a customer off their key, and have the announcement state it accurately. Linked billing also sits inside Claude Platform OAuth, a Beta Service: endpoints, parameters and behavior can change during the beta, and it might not be suitable for production use.